**Q: Honestly, my worry is that Claude Tag hands me something polished and I can't tell whether it's right. Any way around that?**

Put the check into the request itself. Once you know what success looks like, decide how you would recognize that Claude Tag got it right, and ask for work that makes this visible. Three techniques help:

- Give Claude a rubric that describes a good result.
- Ask it to link its sources.
- Ask it to keep what it verified separate from what it inferred.

A line such as "Link the thread behind each claim, and mark which points you confirmed and which you inferred" uses two of these at once and gives you something concrete to follow when you review.